`clear_at` is one of the identifiers in the Claude API feature for mid-conversation system messages and tool changes. Alongside it are messages with `role: "system"` and the pair `tool_addition` and `tool_removal`. The feature also extends to defining a tool inside a message, which is a beta and requires `inline-tools-2026-09-15`. It is relevant on preserved-thinking models such as Claude Mythos 5.1, where altering the top-level `system` prompt or `tools` already sent invalidates later `thinking` blocks.